Between two turns, an HR onboarding assistant swaps in a revised system prompt and also trims some older messages. Its developer has been hashing request bodies in application code to spot such changes and would like the Claude API to do that work.

Cache diagnostics does it on the server. When a request sets `diagnostics.previous_message_id` to an earlier response's `id`, the API takes three steps. It rebuilds the fingerprint (hashes and token-count estimates) for the new request, compares it with the fingerprint stored under that `id`, and attaches a `diagnostics` object to the response.

That object describes the first point of divergence, so a request with two changes yields a report of the first one. The earlier request must itself have included the `diagnostics` object, since the API stores nothing for requests that omit it.